Someone remembers a sentence from earlier work with Claude, searches for it, and the session doesn't come up, although a search for its title does find it. On Claude Enterprise with a customer-managed encryption key (CMEK), the organization's own key, this is expected for one kind of session. Chats added or updated after the key takes effect are indexed under it, but Cowork sessions that run in the cloud aren't indexed at all, which leaves only their titles to match.